**Troubleshooting: Claude Opus 4.8 gives shallow answers to complex problems**

**Symptom.** An application on the Claude API sends multistep problems to Claude Opus 4.8, and the reasoning in the replies is thin.

**Likely cause.** Check the effort parameter, which balances intelligence against token spend. Claude Opus 4.8 honors effort levels strictly, particularly the lower ones. At `low` and `medium` it does what was asked without extending beyond it, and moderately complex work at `low` carries some risk of under-thinking.

**First fix.** Raise effort to `high` or `xhigh` instead of trying to work around the problem in the prompt. The same order applies to hard workloads that under-think at `medium`: increase effort first, then prompt directly if you need finer control.

**If latency forces `low`.** Keep the level and add a targeted instruction to the prompt:

```text
This task involves multistep reasoning. Think carefully through the problem before responding.
```

**Also check thinking.** Claude Opus 4.8 runs with thinking off by default. A request has to set `thinking: {type: "adaptive"}` explicitly to turn on adaptive thinking.

**The opposite symptom.** With adaptive thinking enabled, Claude Opus 4.8 might think more often than you want, which can happen when the system prompt is large or complex. The triggering responds to prompt guidance. Tell the model that thinking adds latency, that it belongs only where it meaningfully improves the answer (typically multistep reasoning), and "When in doubt, respond directly." Measure performance after the change.